After a colleague generated the term's transition paperwork, a clinical teaching fellow sits down to read it and cannot find the files. He also asks whether they have already gone to the new students.

The `/semester-handoff` skill in Anthropic's legal-clinic plugin, from the anthropics/claude-for-legal repository, writes to two paths:

```
~/.claude/plugins/config/claude-for-legal/legal-clinic/handoffs/[semester]/[case_id].md
~/.claude/plugins/config/claude-for-legal/legal-clinic/handoffs/[semester]/_summary.md
```

The first pattern yields one memo per case, and the second is the cohort summary for that semester. Whether anything has been released depends on the clinic's supervision model, because the skill's last step routes the output accordingly: formal queue, configurable flags or lighter-touch. Under a formal review queue, every handoff memo waits in the queue before release to the incoming student, and the professor approves, edits or returns it. The supervision style is recorded in `CLAUDE.md` in the same config directory.